**Dashboard shows tokens remaining but no ceiling**

*We draw a gauge of remaining tokens against the total allowed. After moving our OpenAI SDK test traffic to Claude, the remaining number updates fine, but the maximum is blank. We read it from `x-ratelimit-limit-tokens`.*

The gauge is looking for a header that never arrives. With the OpenAI SDK compatibility layer on the Claude API (Anthropic's support for calling Claude from OpenAI's client libraries), `x-ratelimit-limit-tokens` is not returned, and the token limit is found in `x-ratelimit-tokens`. The remaining count works because `x-ratelimit-remaining-tokens` is fully supported under its OpenAI name.

```python
# headers: the HTTP response headers (Python)
token_limit = headers.get("x-ratelimit-tokens")
tokens_left = headers.get("x-ratelimit-remaining-tokens")
```

A gauge for requests needs the same fix: read `x-ratelimit-requests` rather than `x-ratelimit-limit-requests`.